**Top-level fields of a Get Deployment Run response**

Get Deployment Run, the beta Claude API endpoint for reading one Managed Agents deployment run, has an example 200 response with eight top-level fields: `id`, `agent`, `created_at`, `deployment_id`, `error`, `session_id`, `trigger_context` and `type`. A deployment run is the record of a single deployment execution. The `type` field has this value:

```json
"type": "deployment_run"
```